**Bearer token audience restriction (Claude Managed Agents, beta)**

Audience restriction is the rule for the token that your OAuth authorization server hands back after accepting a workload authorization grant. The grant is a short-lived JWT from Anthropic that identifies an agent in Claude Managed Agents and its organization. Once all verification checks succeed, your server issues a bearer access token and limits its audience to the value sent in the request's `resource` parameter. With a request carrying `resource=https%3A%2F%2Fmcp.example.com%2Fmcp`, the token's audience is `https://mcp.example.com/mcp`. Workload authorization grants are a beta feature, available by request.